**Q: Is it fine to give a 3 a.m. scheduled agent the same approval-gated tools that our daytime agent has? This is on self-hosted Claude Managed Agents.**

Avoid it. A scheduled run can stop to wait for a person, and a wait for approval can hold a worker for an hour. At 3 a.m. there is probably nobody to approve anything.

Two steps address the problem. Give the agent in the scheduled deployment tools that need no approval. Then say in the run's first message that nobody is there to answer questions, for example:

```
Write the nightly report. Nobody is available to answer questions during this run.
```